Excel's Formulas → Name Manager lists the named ranges in a workbook, and Claude is told to review them before putting any data into a three-statement template. The reason given is that templates often attach names to key inputs and outputs, commonly revenue growth rates, cost percentages, the scenario selector cell, and outputs such as Net Income, EBITDA, Total Debt and Cash. Inputs then have to go in the cells that feed those ranges. This guidance belongs to the 3-statement-model skill in Anthropic's GitHub repository anthropics/financial-services.